A search hit in Level 2 of the Claude Cookbook's RAG (retrieval augmented generation) guide, published July 2, 2024, comes back with everything needed to build a prompt: the chunk's heading, its full text and its summary. Python code can read them straight from the result, as shown below. They are available because the `SummaryIndexedVectorDB` class assigns the entire list of loaded chunk items to its metadata with `self.metadata = data`.

```python
chunk = result["metadata"]
chunk['chunk_heading']
chunk['text']
chunk['summary']
```